An inline session runner is included in the Claude Console for Claude Managed Agents (beta). Once an agent has been configured, the runner starts a test session for it directly, accepts the messages a developer sends and shows the session's event stream. All of this happens on the same page, so testing calls for neither code nor a move elsewhere in Console.